**Experimental betas turned off on an Auto mode test device**

Turning experimental betas off, through a compliance policy or through a device's own Claude Code managed settings, takes priority in Claude Desktop and can show up when you test the provider's Auto mode review through an LLM gateway. A later `requested` line in the diagnostic report means that you can disregard the entry. Without one, look for `CLAUDE_CODE_DISABLE_EXPERIMENTAL_BETAS` in that device's Claude Code managed settings. The entry in question is a `not_requested` line that pairs a `switch` of `on` with the reason `betas_disabled`.